A ski resort's operations developer wants Claude to update lift schedules in a desktop planning program. His first idea is to run everything on the office PC that staff use all day.

The computer use tool on the Claude API (`computer_toolset_20260801`) requires something different: a sandboxed computing environment, so that Claude interacts with applications and the web safely. He has to provide five parts:

1. A virtual display that renders the desktop Claude receives as screenshots.
2. A lightweight desktop environment with a window manager and panel.
3. Preinstalled applications for Claude to work in.
4. Tool implementations, meaning code that turns Claude's requests into real operations.
5. An agent loop, the program that carries actions to the environment and results back to Claude.

His application runs every call in that environment. The tool isn't currently available in Claude Managed Agents.